What a charity says its mission is, which programs it runs, and which geographic area it concentrates on are the details a person needs to understand it. Claude can pull all three from a detailed nonprofit profile, along with a link that goes directly to the organization's website. Those profiles and links reach Claude through the Benevity connector, available on every paid Claude plan.